A week after his catering company signed up for a Claude Team plan, Kwame sees an event coordinator letting Claude navigate a venue's booking site in her browser. He is the organization's owner and does not remember switching anything on.

Nothing was changed behind his back. The coordinator is using Claude in Chrome, a browser extension that allows Claude to read, click and navigate websites on a user's behalf, and on Team plans the extension is enabled by default. If Kwame is happy with that, he can leave the setting alone. If he prefers that users not have access, he signs in with his Owner or Primary Owner account, goes to Organization settings > Claude in Chrome, and turns off **Enable for your team**. That toggle applies to the entire organization.